A Model Context Protocol (MCP) server cannot, under the final Skills Extension (SEP-2640, created 2026-04-23), advertise a whole Agent Skill directory as a ZIP file or a gzip-compressed tar file. Such pre-packed bundles were once drafted as a second way to retrieve a skill, offered next to the `uri` in the skill's entry. During review the Core Maintainers took the idea out, and the SEP now lists it as a deferred feature under the name archive distribution.